**Zoom Developer Sandbox**

The Zoom Developer Sandbox is a test-account option for ISV partners, as described in the testing guide of the Zoom plugin in Anthropic's knowledge-work-plugins repository. It provides an isolated test environment that has multiple test users. The guide says that ISV partners can request sandbox accounts, and that the way to do so is to contact the Zoom partnership team. It appears as the second option, after using a developer's own account.